An administrator at a publishing house adds a step to his setup script that gives the house's translation pipeline its own machine identity. He plans to send his Admin API key with the request, and that will not work. The beta Create Service Account endpoint of the Claude API, `POST /v1/organizations/service_accounts`, does not accept Admin API keys. It requires an OAuth access token with the `org:admin` scope.

Such a token comes from one of two places. He can log in from the command line:

```bash
ant auth login --scope org:admin
```

Alternatively, the token can come from a workload identity federation rule. Either way, it goes in the request as `Authorization: Bearer` followed by the token. If he wants the new service account to have the `admin` role, he may need an interactive credential: a user OAuth token or a Console session.